**Q: I've been told my MCP conformance scenario needs a "traceability file". What goes in it, and do I only list the MUSTs?**

List the SHOULDs as well. SEP-2484 (created 2026-03-27) has the structured file account for every MUST, MUST NOT, SHOULD and SHOULD NOT in a Model Context Protocol proposal. Each one points to the check that exercises it or carries a written exclusion. The file is named `sep-NNNN.yaml` and lives in the conformance repository:

```yaml
sep: 1234
spec_url: https://modelcontextprotocol.io/specification/draft/section#anchor
requirements:
  - check: sep-1234-foo-present
    text: "MUST include `foo` in the response"
  - check: sep-1234-qux-present
    text: "SHOULD include `qux` when available"
  - text: "MUST be rendered in a monospace font"
    excluded: "Client rendering; not observable at the protocol level"
```

The first two rows map to checks, and the third is an exclusion with its reason. MAY requirements need no rows.